To give paged results one shape whatever kind of item they hold, the Canopy project management app uses a function that takes an item schema and wraps it. The resulting Zod object holds an array of those items under `items`, alongside `total`, `page`, `limit` and `hasMore`. Its type parameter extends `z.ZodTypeAny`, so any Zod schema can be passed in. The Canopy build plan, in Anthropic's archived `riv2025-long-horizon-coding-agent-demo` repository, names the function `PaginatedResponseSchema`.

```typescript
<T extends z.ZodTypeAny>(itemSchema: T) =>
  z.object({
    items: z.array(itemSchema),
    total: z.number(),
    page: z.number(),
    limit: z.number(),
    hasMore: z.boolean(),
  });
```